**Briefing: what the funding-digest skill records about each round**

The S&P Global plugin's funding-digest skill turns funding data into a one-slide PowerPoint in which each deal links to its Capital IQ profile. The round data arrives in two stages.

The first stage lists rounds through `get_rounds_of_funding_from_identifiers`. A deal flow digest almost always needs `role="company_raising_funds"` here. The investor role, `company_investing_in_round_of_funding`, is reserved for cases that specifically analyze an investor's portfolio activity.

The second stage adds detail. Every `transaction_id` from the successful results is gathered and passed to `get_rounds_of_funding_info_from_transaction_ids(transaction_ids=[all_funding_ids])`. Since the tool handles batches efficiently, the IDs go in a single call or a few calls, not one call per transaction.

For each round the skill extracts:

- the `transaction_id`, which the Capital IQ deal link needs
- the announcement date, when the round was publicly announced
- the close date, when the round officially closed
- the amount raised
- pre-money and post-money valuations, if disclosed
- lead investors
- round type (Series A, B, C, etc.)
- security terms
- advisors
- pricing trend: up-round, down-round or flat

The two dates are mandatory on the slide. Announcement and close dates must always appear in the deal table, and when just one of them is available, it is shown and the other is marked "—".